**Organization settings > Roles under the unified HIPAA configuration**

Organization settings > Roles is where a Claude Enterprise organization that uses custom roles grants permissions for Claude Code cloud features. Under the unified HIPAA configuration, the setting for organizations that handle protected health information under a Business Associate Agreement with Anthropic, these permissions must be added before members with custom roles can use the features. Remote Control takes two permissions together: the cloud sessions permission and the **Claude Code remote control** permission. Scheduled tasks are granted through a separate permission of their own.